`"updates"` and `"titles"` are two beta values of the thinking display setting, which determines the text that `thinking_delta` events carry in a Claude Messages API stream. `"updates"` streams only the progress updates that some models write between tool calls. `"titles"` streams short thinking titles that say what Claude is working on, with at most one title in each delta.